**Session idle timeout** is the Claude for Government setting that controls how long a session, meaning one sign-in from a browser or a Claude application, can stay inactive before it expires. The user's agency or organization can change the period. Once a session expires from inactivity, the browser tab or the application prompts the user to sign in again.